"Decomposition follows context, not problem type" is the second of three checks in Anthropic's article "Building multi-agent systems: When and how to use them." Decomposition here means how work is divided among agents. Before adopting multiple agents, a team should confirm that it can group work by the context each piece requires and not by the kind of work it is. In the article's example, the agent that handles a feature should also handle that feature's tests, since it already holds the necessary context.